A `stop_reason` other than `"tool_use"` tells a Claude API application to leave its client tool loop, the cycle in which the application runs tools and returns their results. It does not tell the application that the answer is complete. Claude may have produced its final answer, or it may have stopped for another reason, and the application should handle that second case. Values that cause the exit include `"end_turn"`, `"max_tokens"`, `"stop_sequence"` and `"refusal"`.